# Comparing the hostname rules for Enterprise Managed Auth, with and without an MCP tunnel

Enterprise Managed Auth (auto-connect, on Claude Team and Enterprise plans) has Claude exchange a signed identity assertion for an access token at a connector's authorization server. Two fields in that server's metadata, `issuer` and `token_endpoint`, are subject to hostname rules, and an MCP tunnel adds a stricter one.

**Rules for every authorization server**

* `issuer` matches the URL from which Claude fetched the metadata (RFC 8414 section 3.3).
* `token_endpoint` shares a registrable domain with `issuer`. The hosts themselves may differ, so the issuer `https://www.example.com` can pair with `https://api.example.com/token`.
* `issuer` stays fixed. Changing it after customers are set up, by as little as a trailing slash, stops their Claude-issued sign-ins, meaning those in which Claude itself signs the assertion.

**Additional rule behind an MCP tunnel**

The authorization server must be on the connector's own tunnel, with both fields using a hostname on its tunnel domain. For the connector `https://docs.abc123.tunnel.anthropic.com/mcp`, that domain is `abc123.tunnel.anthropic.com`.

* Both fields on `docs.abc123.tunnel.anthropic.com`: Claude signs users in.
* Both on `auth.abc123.tunnel.anthropic.com`: Claude signs users in, so the host need not be the connector's own.
* Both on `auth.xyz789.tunnel.anthropic.com`: Claude refuses, since that is another tunnel.
* `issuer` on `auth.abc123.tunnel.anthropic.com` with `token_endpoint` on `auth.example.com`: Claude refuses.
* `issuer` on `auth.example.com` or `auth.example.corp`: Claude refuses, wherever `token_endpoint` points.

A pair of `example.com` URLs that satisfies the general rules therefore still fails for a tunneled connector.